Priyanka started a task from her phone and now wants to continue it at her desk. She runs `claude --teleport` with no session ID, expecting a list to choose from, but the session picker shows `Couldn't load cloud sessions`. A teammate on an older install remembers different wording for the same trouble.

Both are right. Before Claude Code v2.1.328, the picker's message read `Couldn't load Claude Code sessions` or `Error loading Claude Code sessions`. Any of these can appear when a valid claude.ai sign-in is missing, because `claude --teleport` requires one. An API key, a Console sign-in, or stale stored account details won't do. Priyanka runs `claude auth login` in her shell, signs in with her claude.ai account, and runs `claude --teleport` again.